**Getting a writable `/mnt/memory` on macOS without restarting**

A Mac is ready for a self-hosted Claude Managed Agents worker with memory stores (Claude API beta) when `ls -ld /mnt /mnt/memory` prints a first line ending in `/mnt -> System/Volumes/Data/mnt` and a second naming the worker's user as owner. To get there, create the directory, using the worker's username in place of `"$USER"` when it isn't yours:

```bash
sudo mkdir -p /System/Volumes/Data/mnt/memory && sudo chown "$USER" /System/Volumes/Data/mnt/memory
```

Append the mapping a single time:

```bash
printf 'mnt\tSystem/Volumes/Data/mnt\n' | sudo tee -a /etc/synthetic.conf
```

No reboot follows, since the link gets built by `apfs.util`:

```bash
sudo /System/Library/Filesystems/apfs.fs/Contents/Resources/apfs.util -t
```